**Reviewing a teammate's permissions spreadsheet for Claude Models on Google Cloud (Anthropic managed). She has six rows for vaults and left credentials blank. What did she miss?**

Vaults have seven Google Cloud IAM permissions, so compare her rows with the full set: `vaults.create`, `vaults.get`, `vaults.list`, `vaults.update`, `vaults.archive`, `vaults.delete` and `vaults.verify`.

The credentials stored in a vault are reached through routes under `/v1/vaults/{vault_id}/credentials`, and four of those seven permissions authorize them:

| Credential operation | Permission |
| --- | --- |
| Read | `vaults.get` |
| Create, change or delete | `vaults.update` |
| Archive | `vaults.archive` |
| Check a stored MCP OAuth credential | `vaults.verify` |

For the role columns, `roles/claude.user` and `roles/claude.admin` hold all seven, while `roles/claude.viewer` holds only `vaults.get` and `vaults.list`.